**Briefing: the "Stop babysitting your agents" session at Code w/ Claude 2026**

"Stop babysitting your agents" was a session at Code w/ Claude 2026, and its subject was routines in Claude Code. The session page offers a recording to watch.

The description opened with a claim about what routines change. In its words, "Routines turn Claude Code into a proactive teammate that reads your repo and opens a PR before you've opened your laptop." Here "repo" is the developer's code repository and "PR" is a pull request, a proposed set of changes submitted for review. The point of the claim is timing: the pull request is already open by the time the developer sits down to work.

Attendees were promised three things:

1. They would see one routine built end to end, from start to finish.
2. They would learn the decisions that sit behind any routine, which the description named as trigger, context and steering.
3. They would leave "one /schedule command away" from a first routine of their own.

The second promise was framed as general. The description spoke of the decisions behind "any routine", so the three decisions were presented as applying beyond the single example built during the talk. The third promise named the command, /schedule, that the description tied to getting a first routine.